**Permission settings for Claude Code agent teams**

Permission settings are the place to cut down on approval requests from teammates in a Claude Code agent team. An agent team is an experimental feature, disabled by default, in which one session acts as the lead and coordinates other Claude Code instances called teammates. Pre-approve common operations in your permission settings, and do it before you spawn the teammates, so that they raise fewer permission prompts while they work.